**`include_inherited` default in List Workspace Rate Limits**

`include_inherited` is an optional boolean query parameter of the Claude API's List Workspace Rate Limits endpoint, and its default is `false`. With that default, the endpoint returns only the rate-limit groups and limiter types (such as `requests_per_minute`) that have a workspace-level override, meaning a value stored for the workspace itself. Values that the workspace merely inherits from its organization are left out of the response.

```
GET /v1/organizations/workspaces/{workspace_id}/rate_limits
```